A user who tells Claude Duet, Anthropic's proactive agent, to "send a note to my dentist about my tooth pain" generally won't be asked for further approval, since making the request is itself treated as consent. Without explicit approval from the user, Claude Duet will not share private information such as health or finances. Of the two tiers of sensitive information that Anthropic defines for the agent's message checks, this is the one named "Needs consent to share".